**Where versus how long**

Limiting a credential by location and limiting it by time are separate protections. For the time side, a Claude Platform organization can give keys a short expiration or adopt Workload Identity Federation, where short-lived tokens take the place of keys. In Claude Enterprise, note that Enterprise Admin API keys have no expiration. Location is the part handled by the beta IP allowlist, and adding a short expiration or federation in Claude Platform is safer than depending on that list by itself.